An accounts receivable clerk knows that a customer paid in crypto but would rather not compare amounts against every ledger line by hand. He asks where candidate matches could come from.

In the TRES Finance plugin for Claude Code, the `tres-invoice-bill-matching` skill draws them from three TRES queries. `erpInvoices` fetches invoices from the connected ERP (Xero, QuickBooks Online or NetSuite), and `erpBills` fetches bills. Both come with embedded match suggestions. A third query, `subTransactionToInvoiceMatchSuggestions`, provides pre-computed suggestions that pair a ledger sub-transaction with an invoice.

The skill tells Claude to show numbered options and prompt the clerk to pick a number, or to type `more` to widen the search with a contact name, date or amount. If he answers "none of these", the skill has Claude stop with no match made.